To find which content an Anthropic reviewer viewed, look in the Access Transparency event (`anthropic_access`) on the Compliance API Activity Feed for an object such as `{ "type": "message", "id": "msg_1234ABCD" }`. The identifier can also be null. `message` is the only type for now, and more may be added. No containing conversation ID is available yet: the `parent` member stays `null` or is left out until resources with parents are supported. The object carrying these members is `resource_details`.